Removing a setup token from a cluster and revoking it are separate jobs on a Claude Enterprise MCP tunnel. Revocation is done by an Owner. Removal applies only to Helm installs that stored a token, comes first, and is safe because a running install works without the token. It needs no change to the `certificates.setupTokenSecret` value, as upgrades and syncs keep working afterward. On Docker Compose, skip it. On Helm, delete the `tunnel-setup` Secret, replacing `mcp-tunnel` if your install name differs:

```bash
kubectl -n mcp-tunnel delete secret tunnel-setup
```